**A pairing session: Claude keeps asking about the weather tool's output**

Two engineers are looking at an assistant built on the Claude API. It calls a weather tool, and the application returns the output in a `tool_result` block, the content block that carries a tool's output back to Claude.

**Ines:** The forecast arrives, and then Claude asks the user whether it should really follow the formatting rule. In another run it refused to act on the result.

**Marek:** Those are the two signs that Claude has flagged a result as prompt injection, meaning outside content that tries to give it orders. What does the tool return?

**Ines:** The forecast, plus a line we tack on: "Answer in one sentence and use Celsius."

**Marek:** That line is the likely cause. Claude is trained to regard instructions inside tool results as potentially untrusted third-party content. You wrote the sentence, but you delivered it through that channel.

**Ines:** So the result holds the forecast and nothing else. Where does my rule go?

**Marek:** One option is a `user` turn that comes after the `tool_result` block. The other is a mid-conversation system message, a system instruction placed partway through the conversation. Only supported models accept that one, so check the model you call before depending on it.

**Ines:** Any catch with the `user` turn?

**Marek:** One. If a server tool call is still waiting, meaning its `server_tool_use` or `mcp_tool_use` block has no result block, and the previous `stop_reason` was `tool_use`, that user message must contain only the `tool_result` blocks. Content after them keeps the waiting tool from running.